**What exactly does Identity & Access cover in a Claude Enterprise custom role? View vs. manage?**

Identity & Access is one of the admin permission areas on a custom role's Permissions tab, and it applies to members whose role is set to "Custom."

With "Can view," the member sees SSO and SAML configuration, verified domains, domain memberships, the IP allowlist, session settings, group definitions, role definitions, and provisioning settings, all read-only.

"Can manage" adds the ability to edit SSO, manage domains, edit the IP allowlist, edit session settings, create and edit groups and roles, and configure provisioning.

Because a manager of this area can edit roles, including their own, they can expand their own access. Keep "Can manage" for trusted security and IT administrators.